`claude.googleapis.com` is the service name under which Cloud Audit Logs files API activity for Claude Models on Google Cloud (Anthropic managed) in your Google Cloud project. Only requests that pass through this service get an entry. A person opening the Claude Console shows up in the Admin Activity logs, but the logs can miss what happens afterward. For a record of changes made inside the Claude Console, turn on the Compliance API and read its Activity Feed.